The `demand-intake` skill belongs to the litigation-legal plugin in Anthropic's claude-for-legal GitHub repository, and it gathers context for a demand letter into a file called `intake.md`. Before that file is saved, the skill tells Claude to show the user the draft intake and to flag anything thin. It supplies this wording for the prompt, where the bracketed placeholder stands for the weak areas Claude has noticed:

> Here's the intake. I notice [thin spots]. Before I save, anything to add?